The owner of a five-person print shop reads an AI summary of labor regulations and senses that something is off, though no single sentence looks wrong. Claude Academy's AI Fluency for Small Businesses course offers checks for that situation as part of Discernment, the skill of judging AI output. First, he notes missing perspectives, asking for example whether the summary addressed how the regulation affects businesses of his size specifically. Second, he flags any information that seems outdated, that is overly general, or that conflates rules from different jurisdictions. Rereading with those questions, he might find that the summary never mentions very small employers and that one paragraph appears to blend state and federal rules, and he marks both.